**How to build a configuration change feed from Managed Agents webhooks**

A team channel that announces configuration changes in Claude Managed Agents can be driven by webhooks, provided you know what each "updated" event counts as a change.

**Step 1: subscribe first.** In the Console under Manage -> Webhooks, select the types below. Events emitted before you subscribe are not backfilled.

**Step 2: cover agents.** Choose `agent.created`, `agent.updated`, `agent.archived` and `agent.deleted`. Word the `agent.updated` message as "new version published", which is its only trigger. Agent updates that leave the version unchanged will be absent from the feed.

**Step 3: cover scheduled deployments.** `deployment.updated` reports changed properties, an edited schedule for instance. Add `deployment.created`, `deployment.paused`, `deployment.unpaused` (sent when the schedule resumes), `deployment.archived` and `deployment.deleted`. Avoid wording that says someone archived the deployment directly, since archiving or deleting its agent also leads to `deployment.archived`.

**Step 4: cover environments.** The four types are `environment.created`, `environment.updated`, `environment.archived` and `environment.deleted`. An update that alters no field stays out of the feed, as does archiving an environment for a second time. Deleting an environment is always an event, even if it had been archived beforehand.

**Step 5: decide about sessions.** `session.updated` belongs in the feed if you care about changes to a session's name or configuration. Leave out `session.outcome_evaluation_ended`: it reports that the outcome grader finished one iteration, which is progress in the work and not a configuration change.

**Step 6: fill in the details.** Payloads carry IDs only, so fetch the resource to describe its present state. Skip the fetch for the `.deleted` types and post the deletion as received.